XML tags in Claude prompts come with two best practices. First, tag names should be descriptive and stay consistent across an application's prompts. Second, tags should be nested when the content has a natural hierarchy. Documents are the standard case: the collection sits inside `<documents>`, and each item sits inside `<document index="n">`, where n is its number.

```xml
<documents>
  <document index="1">...</document>
  <document index="2">...</document>
</documents>
```

Both practices apply to current Claude models, including Claude 4.6 and later models and Claude Haiku 4.5.